**When the fallback model says no too**

A true-crime research assistant shows a blank bubble on rare occasions. Its developer had removed the "unable to answer" screen after arranging for a second model to cover refusals, assuming some answer would always arrive.

Server-side fallback, in beta on the Claude Messages API, doesn't guarantee an answer. The app sends a request with the `fallbacks` field and the `server-side-fallback-2026-07-01` beta. When the requested model, such as `claude-opus-5-6`, declines, the API sends the same request to the fallback model. If that model answers, the app gets the answer with a `fallback_message` entry in `usage.iterations`. If the fallback model also declines, the app receives the last refusal.

The fix is to restore the screen and show it whenever `stop_reason` is `refusal`.